Optimizing Claude's performance for TurboTax involved extensive collaboration between two companies. Anthropic gave its customer direct access to expert researchers, and that close partnership was "instrumental in pushing output quality" for the people using the product. The assessment belongs to Nhung Ho, Vice President of AI at Intuit, the company that worked with Anthropic's team on the optimization.